**The deploy check passed, the load test continues, the screen stays blank**

With two slow calls in flight through Claude API async tools, Claude may summarize the finished check and immediately call the wait tool for the load test. That summary comes ahead of a tool call, and on some models it can arrive as an empty `thinking` block, so the user sees nothing. Where the summary has to be shown, give Claude a tool that messages the user. It improves the odds without removing the case of text followed by `wait`. The model-independent sample of such a tool is named `send_to_user`.